What `$message->parsedOutput()` returns in the Claude PHP SDK depends on whether parsing worked. On success it gives an instance of the class you passed as the structured outputs format, the class that describes Claude's JSON reply. On failure the value is `null` or an error array. Narrow the type with `instanceof` before touching any field.

```php
$contact = $message->parsedOutput();
if ($contact instanceof ContactInfo) {
    var_dump($contact);
}
```

`ContactInfo` is a class implementing `StructuredOutputModel`, sent as `outputConfig: ['format' => ContactInfo::class]`.